**Q: My handler for Claude tool calls deals with exactly one call per response. Can I count on that, or do I have to ask for it?**

Ask for it. A Claude response can call several tools at once, a behavior called parallel tool use, so one response may hold multiple `tool_use` blocks. To request at most one call in each turn, set `disable_parallel_tool_use` inside `tool_choice` on the Messages API request. In the Python SDK:

```python
response = client.messages.create(
    model="claude-opus-5-6",
    max_tokens=1024,
    tools=tools,
    tool_choice={"type": "auto", "disable_parallel_tool_use": True},
    messages=messages,
)
```

Note the wording "at most one." With type `auto`, Claude still chooses on each turn whether to call a tool or respond directly, so your handler should also cope with a response that has no tool call.